Which Anthropic policies cover a Claude for Education plan depends on the role Anthropic plays with the data. In the data processor role, use of the plan falls outside both the Anthropic Consumer Terms of Service and the Privacy Policy. In the data controller role, when Anthropic provides Claude services to the university, its collection, use and sharing of personal information is described in the Privacy Policy.